**Worked example: a Security posture status report for three organizations**

A security team runs three Claude Enterprise organizations under one parent organization and wants a report of where each stands on Anthropic's recommended security controls. The Compliance API's Security posture results endpoint is meant for this kind of reporting. It reads one organization per call, so the job makes three calls. Each response reflects the time of the request and includes nothing about earlier states.

For every control listed, the job takes three fields: `id`, `display_name`, and `rating`. The value of `rating` is one of `passed`, `failed`, `not_attested`, or `descriptive`, which gives the report four groups.

Suppose the first organization has no attestation, meaning a person's recorded statement about a control, in effect on two controls that the response lists. The automatic control `sso_enabled` is rated by its automatic check of the current value against the recommended value. The manual control `oauth_conditional_access`, which only a person can decide, shows `not_attested`.

The second organization's list lacks a control that an administrator sees on the Security posture page in claude.ai. The team does not treat this as a parsing bug, since the response leaves out some controls and some attestations, and the page, endpoint, and Activity Feed can differ as a result.

The third call returns 404. Someone had turned off that organization's Security posture page, and the 404 lasts until the page is turned on, even for the parent organization's key. The team marks this organization as unavailable. Had the page not been turned off, a 404 would still have been possible, because some organizations receive it while meeting every availability condition.